**Q: Model allowlist in the unified Claude experience: chat only, or agentic tasks too?**

Both. On Enterprise plans, the model allowlist that an admin sets applies to chat and to agentic work in the new unified Claude experience, which admin settings call Chat and Cowork unified. In that experience, a conversation begins as a chat and moves into a Cowork cloud session when a task needs agentic work, such as running code or working with files. The allowlist covers the conversation in both modes, so the move from chat into a cloud session doesn't give a member access to a model that the admin left off the list.